**How to begin tagging claude.ai projects through the Admin API**

Anthropic's claude.com changelog entry of Dec 10, 2026 announced the Admin API for project tags as a beta for eligible Claude Enterprise organizations. The setup below applies to those organizations, and it is split between one action in claude.ai and three operations in the API.

**First, in claude.ai**

An organization owner creates a tag key. A tag key is a reporting category, and cost code is one example. This is the starting step, and it takes place in claude.ai before the API work begins.

**Then, with the Admin API**

1. List tag keys. This operation shows the reporting categories that exist for the organization.
2. Add values to a key. A value is a specific code within the category, such as one particular cost code.
3. Set tags on a project. This attaches a tag to a claude.ai project.

**The result in reporting**

Once projects carry tags, the organization's Claude Enterprise usage and cost reports group by those tags. Anthropic illustrated the announcement with an Admin API response that tags a project with `cost_code` `CC-4410`. In that illustration, `cost_code` is the reporting category and `CC-4410` is the code applied to the project.